Which secrets does this connection depend on, and how long does each last? A developer at a coffee roaster asks this after inheriting the link between Claude and the company's roast-log tools.

The link is a Claude Enterprise MCP tunnel whose certificates were created by the tunnel stack's setup component. In that arrangement, there are four credentials:

- The connect token lets a tunnel client connect and receive requests. It lasts 90, 180, or 365 days.
- The setup token lets the setup component add, view, and revoke the tunnel's CAs. It lasts 1 or 7 days.
- The server certificate identifies the proxy to Anthropic and lasts 90 days.
- The certificate authority (CA) signs the server certificate and lasts 5 years.

An Owner or Primary Owner selects the two token lifetimes. Teams that use their own certificates need no setup token, and their upkeep differs.